`admin_policy_enforced` is the only clue a developer of a moving company's estimate bot has. It sits on a Google page titled "Access blocked," which appears when she opens the Claude Console. She tries another browser, then rereads her project roles.

Neither addresses the cause. Google treats the Claude Console of Claude Models on Google Cloud (Anthropic managed) as a third-party app, and this page means Google is blocking that app for her. Another code it can carry is `access_not_configured`. The block stays until her Google Workspace or Cloud Identity administrator allows the app, under **Security > Access and data control > API controls** in the Google Admin console.

The page deserves a full read, because it can show a message from the administrator or offer a way to request access. After a request, the administrator finds the app under **Apps pending review**.